# Troubleshooting Cowork plugins

These entries cover plugins in Cowork, the packages managed under **Customize > Plugins** that add skills, connectors, agents, and hooks.

**The plugin is installed, but Claude can't reach the service it's built for.**
Access to an external service comes from a connector, which is an MCP server. Selecting a marketplace plugin and clicking **Install** doesn't add any connector or sign you in to it. Open the plugin, go to its **Connectors** tab, and add or connect each connector there.

**A file in the skill viewer says "too large to preview".**
The in-app skill viewer only previews individual files up to 1 MB. A bigger file is listed with that label, yet Claude can still use it at runtime. Nothing needs fixing.

**A plugin appeared that you never installed.**
Look for the label **This plugin is required by your organization**. On Team and Enterprise plans, administrators can require plugins for the whole organization, and those install automatically.

**A plugin can't be removed.**
For a plugin that you installed, removal is done by opening it under **Customize > Plugins** and selecting **Remove**. That isn't possible for one marked **This plugin is required by your organization**.

**Cowork shows a warning before updating a plugin.**
Updates come from the marketplace that the plugin was installed from. If you've edited the plugin's files locally, Cowork detects the change and warns you before an update would overwrite your edits.